At a public library's reference kiosk, patrons normally get thorough answers with reading suggestions. Ten minutes before closing, staff want short replies so the queue clears. The developer assumes that one prompt has to cover both cases.

A single Claude Messages API request can hold instructions in two places. The top-level `system` field covers the entire conversation. A mid-conversation system message, a `role: "system"` entry in `messages`, applies from its position onward, and in a conflict it takes precedence over the top-level field for the turns that follow it. With the Python SDK:

```python
client = anthropic.Anthropic()

response = client.messages.create(
    model="claude-opus-5-6",
    max_tokens=1024,
    system="You are a library reference assistant. Give thorough answers.",
    messages=[
        {"role": "user", "content": "Where do I start with Byzantine history?"},
        {"role": "system", "content": "The library closes in ten minutes. Answers are now limited to two sentences."},
    ],
)
```

The reference-assistant role still holds, because only the length instruction conflicts.